The verification step for a customer-linked Enterprise Frontier Safeguards (EFS) workspace on Claude Platform comes before any real traffic. The serving company sends test requests through the linked workspace, carrying the customer's user profile ID. With Amazon S3 the goal is to confirm that the attach took effect, and with Google Cloud Storage it is to confirm that objects arrive. The customer then checks their bucket for the new objects, looking in their own folders on Google Cloud Storage.